Risk Assessment, the ninth section of the Task 1 (Company Research) template in the initiating-coverage skill, sorts risks into four categories, and every risk comes with a description. The skill is part of the equity-research plugin in Anthropic's financial-services GitHub repository. The template lays the categories out this way:

```
Company-Specific Risks:
[4-6 risks with descriptions]

Industry/Market Risks:
[3-4 risks with descriptions]

Financial Risks:
[2-3 risks with descriptions]

Macroeconomic Risks:
[2-3 risks with descriptions]
```